**Checklist: Running `ant` in an Unattended Job**

Review these points before a scheduled or CI job calls the `ant` CLI.

**Credential on standard input.** `--api-key-stdin` reads an API key from stdin, and `--auth-token-stdin` reads a bearer token there. Either flag takes everything on stdin, so the request body must travel in flags. This command on the beta agents resource follows that rule:

```bash
printf '%s' "$KEY" | ant beta:agents create --api-key-stdin \
  --name "My Agent" \
  --model '{id: claude-opus-5-6}' \
  --transform id --raw-output
```

**Profile versus environment.** A job that selects a named profile with `--profile` gets that profile ahead of `ANTHROPIC_API_KEY` and `ANTHROPIC_AUTH_TOKEN`, provided it runs the latest version of `ant`.

**Output format.** Create and modify commands default to `auto`. List and retrieve commands print indented JSON when piped but open the interactive explorer when writing to a terminal. Set `--format` to get the same result in both settings.

**Color.** By default, `ant` colors stdout only for a terminal. `--no-color` turns color off and `--color` turns it on. Both override `NO_COLOR`, and neither overrides `FORCE_COLOR`, so look for that variable in the job's environment.

**Retries.** `--transform` applies a GJSON path to the response. Suppose `id` above were mistyped as `idd` and matched nothing in the response body. The command would print an error and the body to stderr, write nothing to stdout, and exit with code 1. The request was already sent, so the agent exists anyway. The same failure applies to any single-resource command and to a list run with `--format raw`. Read stderr before rerunning a create command.